**Cost rows: structured dimensions, real tiers, and `list_amount`**

The cost endpoint of Claude's beta Usage and Cost Analytics API returns no `description` string. Where the legacy cost report used `group_by[]=description`, group by `model`, `cost_type`, `token_type`, `context_window`, `service_tier`, `inference_geo` and `speed`; all seven fit in a single request. The `service_tier` value is the actual tier, no longer limited to `standard` or `batch`. Amounts, in cents, carry six decimal places, so legacy `"123.45"` becomes `"123.450000"`. Rows also gain `list_amount`, the cost at list prices.